**What stays fixed in the request body between clouds**

Six body fields look alike in the sample requests for Microsoft Foundry, Google Cloud (Anthropic managed), Google Cloud (Google managed) and Claude Platform on AWS: `"max_tokens": 1024`, a `messages` array holding a `user` message, `"stream": false`, `system` as an array of `{"type": "text", "text": ...}` blocks, `"thinking": {"type": "adaptive"}`, and `tools` entries that pair a `name` with a JSON Schema `input_schema`. Only the Google-managed variant departs from the others, having `anthropic_version` in its body and no `model`. All four are calls to the Messages API's beta Create a Message endpoint.